An inherited setting counts when the Claude Tag API decides whether a channel can be removed: Claude may be on in the channel because of a value the channel inherits, not only one set on it directly. Either way, set `enabled` to false on the channel itself, and remove the channel afterward. An organization with a restricted compliance configuration doesn't need that first step. For others using this Claude Enterprise-only beta, skipping it produces a `400` with the code `slack_channel_enabled`.